**For the self-hosted Claude Managed Agents image builds, I figured `PLATFORM` means the architecture of the laptop I'm building on. Right?**

It describes your Kubernetes nodes, not your build machine. Set `PLATFORM` to the nodes' architecture, such as `linux/amd64`.

It is one of three shell variables that you define before running the `docker buildx` commands:

```bash
REGISTRY=us-docker.pkg.dev/my-project/cma
TAG=1.2.3
PLATFORM=linux/amd64
```

Replace all three examples with your own values. `REGISTRY` has to be a registry that the cluster can pull from. `TAG` is the release's version, which you read from the release archive's name, after the `v`. Don't choose a tag of your own: both Helm charts, `cma-server` and `cma-sandboxes`, expect images tagged with that version.